**Naming Rules and Their Exceptions in the Zoom Windows Meeting SDK**

The Windows Meeting SDK architecture guide in the Zoom plugin, published in Anthropic's knowledge-work-plugins repository, gives naming conventions for the SDK. Comparing those conventions with the names the guide lists shows where guessing a name would fail.

**The rules.** A controller, the object that exposes one feature's methods, is fetched from the meeting service as `meetingService->Get[Feature]Controller()`. Most getters follow a `GetMeeting[Feature]Controller()` shape, such as `GetMeetingAudioController()`, `GetMeetingChatController()` and `GetMeetingVideoController()`. Event listener interfaces are called `I[Feature]Event` or `I[Feature]CtrlEvent`, as in `IMeetingAudioCtrlEvent`, and a listener class derived from one must implement all of its pure virtual methods.

**The exceptions.**

| Name | Feature | How it differs |
|---|---|---|
| `GetUIController()` | UI controls | No "Meeting" in the getter |
| `GetAnnotationController()` | Annotations | No "Meeting" in the getter |
| `GetH323Helper()` | H.323 support | A helper, with no "Meeting" |
| `GetMeetingPhoneHelper()` | Phone dial-in | Ends in "Helper" |
| `IClosedCaptionController` | Captions | Interface drops "Meeting" |
| `IEmojiReactionController` | Emoji reactions | Interface drops "Meeting" |

In the last two rows the getter keeps the prefix that the returned type loses:

```cpp
IClosedCaptionController* captionCtrl = meetingService->GetMeetingClosedCaptionController();
IEmojiReactionController* emojiCtrl = meetingService->GetMeetingEmojiReactionController();
```

**An inconsistency.** Encryption appears under two getter names in the guide. Its controller list gives `GetMeetingEncryptionController()` for E2E encryption, but its sample code uses a different call:

```cpp
IMeetingEncryptionController* encryptionCtrl = meetingService->GetInMeetingEncryptionController();
```